Hume AI is a company that uses Claude, Anthropic's model family, to power voice conversations described as natural and empathetic. According to Anthropic's Hume AI case study, these conversations help Hume's customers build trust with their own users. The case study names three areas where this happens: healthcare, customer service, and consumer applications.